Version one of a home-brewing advisor just printed Claude's words as they came. Version two has to treat reasoning differently from advice, and a loop that receives bare strings gives the developer nothing to branch on.

The stream object from `messages.stream()` in the Anthropic Python SDK can be read in two ways. `stream.text_stream` gives the response text, which suited version one. Looping with `for event in stream:` gives typed events, which is the choice when code must distinguish what Claude may return: text, thinking blocks or tool use.

```python
with client.messages.stream(
    model="claude-opus-5-6",
    max_tokens=64000,
    messages=[{"role": "user", "content": "Why did my stout stop fermenting?"}]
) as stream:
    for event in stream:
        if event.type == "content_block_start":
            print(event.content_block.type)
```

A `content_block_start` event marks the opening of a block, and `event.content_block.type` names its kind, such as `"thinking"` or `"text"`.